`starting_at`, `ending_at`, and `time_bucket_width` follow whole-day rules when a Claude for Government tenant usage key (beta) calls the Analytics API. `starting_at` must be midnight UTC, and so must `ending_at` if it is sent. `time_bucket_width` is either omitted or set to `1d`.

```http
GET https://<claude-for-government-host>/gateway-api/v1/organizations/analytics/cost?starting_at=2026-10-01T00:00:00Z&ending_at=2026-11-01T00:00:00Z&time_bucket_width=1d
x-api-key: <your-tenant-usage-key>
anthropic-beta: analytics-usage-cost-2026-08-24
```

A range that includes today (UTC) has today left out. Yesterday becomes readable at 01:00 UTC today, and a range covering it earlier than that returns a 400 error.